According to the `oss-review` skill in Anthropic's ip-legal plugin (claude-for-legal repository), the linking relationship determines whether copyleft actually triggers. Static linking or compiling together combines works into one binary, a strong signal that it does. Dynamic linking leaves the works separable at runtime; LGPL explicitly permits this ("work that uses the Library"), while GPL's position is contested, with the FSF saying derivative and others disagreeing. Header inclusion or inline functions can create a derivative work depending on how much is included. Subprocess or IPC use, where separate processes communicate over well-defined interfaces, is generally not derivative.